**`Add-AppxProvisionedPackage` for Claude Desktop on 3P**

`Add-AppxProvisionedPackage` is the command that provisions the Claude Desktop `.msix` package for all users of a Windows device when the organization uses a software-distribution tool other than Intune. It applies to Claude Desktop on third-party (3P), the standard app plus a managed configuration for third-party inference. Run it from the system account or from an elevated PowerShell session, replacing the placeholder with the location of the package:

```powershell
Add-AppxProvisionedPackage -Online -PackagePath <path to .msix> -SkipLicense
```